**How to select an Amazon Bedrock service tier in Claude Code**

Amazon Bedrock service tiers let you trade cost against latency. Claude Code picks a tier from the environment variable `ANTHROPIC_BEDROCK_SERVICE_TIER`.

**1. Choose a value.** The variable takes `default`, `flex`, or `priority`. Tier availability varies by model and region, so confirm that the tier you want exists for your combination.

**2. Set the variable.** In Bash or Zsh:

```bash
export ANTHROPIC_BEDROCK_SERVICE_TIER=priority
```

In PowerShell:

```powershell
$env:ANTHROPIC_BEDROCK_SERVICE_TIER = "priority"
```

**3. Know which requests carry it.** A session that has the variable sends its value as the `X-Amzn-Bedrock-Service-Tier` header on every Invoke API request, with one exception: Claude Code's model access checks go out without it. The variable changes nothing for requests to the Mantle endpoint, which serves Claude in the native Anthropic API shape instead of through the Invoke API. It also has no effect on requests that pass through a Claude apps gateway.

**4. Cover background sessions.** An export is not dependable for background sessions that you start from a terminal. They receive an exported value only when the shell that started the supervisor was the one that exported it. To cover them, put the variable in the `env` block of your settings:

```json
{
  "env": {
    "ANTHROPIC_BEDROCK_SERVICE_TIER": "priority"
  }
}
```